A developer evaluating a Claude restaurant-booking agent wants to click a low-scoring case, read its tool calls inline and see scores charted across rounds. Her current report shows only a table with links.

Those features belong to `build-report.mjs`, the full eval viewer associated with the claude-api skill. It offers a sortable per-case table with every metric's score and side-channel columns, click-through transcripts with rendered tool calls and attachments, per-round diffs and trend charts.

The full viewer and its `lib/` are not extracted with the skill, so it is usually absent. She can use it only if `shared/evals/report/build-report.mjs` exists next to the lite builder in the extracted skill directory. Otherwise `build-report-lite.mjs` is the builder to run, and it links to each trace file, the saved transcript of a case, without inlining it.